**How does the MCP tunnel chart remember which tunnel is mine if I never wrote an ID into `values.yaml`?**

It reads the ID back from a Kubernetes Secret. In a programmatic-access install of the Claude Platform MCP tunnel chart (research preview), the setup component creates a tunnel only when the ID is blank:

```yaml
tunnel:
  id: ""
```

After creating it, the component writes the new tunnel's ID and domain into the `mcp-tunnel` Secret. Each time the setup component runs again, whether for an upgrade or a token rotation, it picks up the ID stored there and keeps using the same tunnel, so it never creates a second one. If you set `tunnel.id` to an existing `tnl_...` value from the Claude Console, the chart attaches to that tunnel and creates nothing.